**Q: `createTable` arguments and options in the S&P Global tear-sheet skill?**

The signature in the tear-sheet skill (S&P Global plugin, anthropics/financial-services) is `createTable(headers, rows, options)`. `headers` is an array of strings and `rows` is an array of string arrays. Two options exist, both optional. `fontSize` defaults to 17, which is 8.5pt. `accentHeader` changes the header row: when set, the row gets the ACCENT fill 2E75B6 with white text, and when unset it gets the D6E4F0 fill with black bold text.

```javascript
const fontSize = options.fontSize || 17; // 8.5pt default
const headerFill = options.accentHeader ? COLORS.ACCENT : COLORS.TABLE_HEADER_FILL;
const headerTextColor = options.accentHeader ? COLORS.HEADER_TEXT : "000000";
```